Last night's export arrived late, after the production report had already been written. The production planner wants to run it again but fears ending up with two versions carrying different numbers for the same day.

In Claude for Manufacturing, a plugin in Anthropic's claude-plugins-official repository, the morning-report run is written to be idempotent. That means a re-run for the same production day rewrites that day's report rather than appending a second one. The planner can ask for the report again and still have a single report for that day.

The plugin's scheduling document expects this to happen. Someone will re-run the report, it says, after a late export lands or because the first run was mistrusted. It treats two reports for one day as worse than one, because the meeting then argues about which is right.